**I'm setting up gateway rules per route for Claude Managed Agents. Are there separate URLs for reading, editing and detaching one resource on a session?**

One URL serves all three, so your rules need to match on the HTTP method as well as the path. In Claude Managed Agents (beta), an individual session resource is addressed as `/v1/sessions/{session_id}/resources/{resource_id}`:

```
GET    /v1/sessions/{session_id}/resources/{resource_id}   GetResource
POST   /v1/sessions/{session_id}/resources/{resource_id}   UpdateResource
DELETE /v1/sessions/{session_id}/resources/{resource_id}   DeleteResource
GET    /v1/sessions/{session_id}/resources                 ListResources
```

GetResource returns that single resource, UpdateResource changes it, and DeleteResource removes it from the session. The last line drops the `resource_id` segment and lists everything attached to the session. Let the `anthropic-beta: managed-agents-2026-04-01` header pass through the gateway, since these endpoints require it.